# How to bring a Claude Enterprise reporting pipeline up to date

These steps apply to a pipeline that stores Claude Enterprise cost and usage rows and also archives chat files through the Compliance API.

**1. Allow nulls in three fields.** For data from November 1, 2026 (UTC), cost and usage reports may carry `null` in `model`, `product` and `context_window`. This is true of both the Usage and Cost Analytics API and the Claude Enterprise Analytics API. Relax any parser or column constraint that insists on a value. The three fields can look like this:

```json
{"model": null, "product": null, "context_window": null}
```

**2. Fetch November and December 2026 again.** As of December 22, 2026, some costs appear in the reports while the month is in progress, where earlier they appeared after it closed. Nothing new is being charged, but totals for those two months can exceed the figures you saved before. Request both months and overwrite the stored rows. Do step 1 first, because data for these months falls in the range where nulls can occur.

**3. Search the logs for rejected file IDs.** Look for a 400 reading `Invalid claude_gen_file_id format`. It came from a bug, present until December 11, 2026, that made the Compliance API's generated-file download and metadata endpoints turn away IDs with the `claude_file_` prefix, which could leave an export incomplete. Every ID in a message's `generated_files` array is accepted now.

**4. Recover the files.** Retry the IDs that failed. Where the IDs were discarded, run the chat export again and download what is absent. The code that sends these IDs to the file endpoints can stay as it is.